**Does Claude Tag need an inbound listener?**

A network team getting ready for Claude Tag might expect to stand up an endpoint that receives notifications from connected services. No such listener needs configuring on the organization's side. The reason lies in how Claude Tag handles events and webhooks: a connected service's events, like activity on GitHub, are delivered directly to Anthropic.